**Prompting a cross-session message**

A cross-session message in Claude Code, text sent from one of your sessions to another, can be triggered with an ordinary prompt. Tell Claude what the other session should know or do:

```text
Ask the session running in my other terminal whether the migration finished
```

That line is what you type, not what gets sent. Claude composes the actual message, so the wording varies. Messaging needs Claude Code v2.1.224 or later on macOS and Linux, or v2.1.234 or later on native Windows.